To put `cache_control` on a tool result for prompt caching, or to reshape a tool's output before Claude reads it, you don't have to write the agentic loop by hand. The beta tool runner in the Claude SDKs, which executes tools and returns their results automatically, allows the result to be altered on its way back. This capability is called result modification.